Members of a gym chain ask its chatbot, built on Claude, how to freeze a membership. Two people asking the same thing on different days get different procedures, and the developer wants every answer to rest on the chain's own written policies.

The fitting technique is retrieval for contextual consistency: grounding Claude's responses in a fixed information set. Anthropic recommends it for tasks that require consistent context, with chatbots and knowledge bases as examples.

In practice, the developer supplies the policy entries in the prompt and directs Claude to consult them. Anthropic's IT support example does so by placing entries inside a `<kb>` tag and adding "When helping users, always check the knowledge base first." For the gym, the entries would cover freezing, cancelling and upgrading a membership, giving each conversation the same set of facts to draw on.